**Got `cowork_remote` and `null` from a project-filtered list**

*Filtered by one project, so shouldn't `product_surface` always be `claude_projects`?*

No. `product_surface` identifies the product that created a session, and `project_ids[]` on the Compliance API remote session list (Claude Enterprise, new projects experience) returns some sessions that keep their own value.

Two groups behave this way. The first is sessions moved into the project from a classic project, most of which the filter returns. The second is scheduled task runs with their own session, which can appear if they started on or after November 24, 2026. Expect values such as `cowork_remote`, or `null` when the session is a run of a Claude Code scheduled task.